**Full-disk failures in Claude Code before v2.1.305**

A command that Claude Code can't launch for lack of disk space gets a descriptive result in newer releases, one beginning `The command was not started: this computer's disk is full (ENOSPC)`. Versions earlier than v2.1.305 gave no such description and passed along nothing more than the operating system's error text. A typical result from those versions read:

```text
ENOSPC: no space left on device, open <path>.output
```